# How to keep Auto mode working past February 16, 2027 (Claude Desktop on 3P, Google Cloud's Agent Platform)

Auto mode depends on a safety review of Claude's actions. Claude Code, which runs Claude Desktop's sessions, supplies a built-in safety check for cases where the model provider doesn't review. That built-in check ends for all organizations on February 16, 2027, at 10 AM Pacific Time (18:00 UTC). Afterward, sessions that receive the provider's review work as before, while an action that needs a review and gets none waits for a user's approval or doesn't run.

Complete these steps before that date.

1. **Test every model that users can select.** Follow the procedure Test Auto mode checks on one device, beginning at the step **Start a Code session in Auto mode**.
   - A pass is a diagnostic report that contains a `verdict` line and no `no_verdict` line.
   - Ignore instructions about the **Server-side Auto mode checks** setting, because it has no effect with Google Cloud's Agent Platform.
   - Where the results table says to check a gateway, check the proxy that you set with a base URL key, if you use one.
2. **Update Claude Desktop to 19.9903.1 or later on all devices.** Turns in Auto mode can fail on earlier versions once the check has ended. If you install Claude Code on SSH hosts yourself, update those hosts first.
3. **Handle models without a review.** If the provider still doesn't review actions for a model that your users need when the check ends, turn off **Allow Auto mode** (`autoModeEnabled`). Auto mode then disappears from both the Claude tab and the Code tab after each user quits and reopens Claude Desktop.